**Changing effort from a phone and seeing the current mode**

While commuting, Aiko checks on a data-migration session that she started in VS Code. She wants to change Claude's effort level for a tricky step, and she can't remember which permission mode she left it in.

Remote Control, which connects phones and claude.ai/code to a Claude Code session hosted on a computer, handles both since Claude Code 2.1.234 (August 17, 2026). That release made effort picks from a phone or claude.ai/code apply to terminal-, Desktop- and VS Code-hosted sessions, and the session began publishing its effort level to connected clients.

Sessions started from Claude Code Desktop or VS Code also began keeping phones and claude.ai/code updated on the permission mode as it changes. Model updates were listed for claude.ai/code only, so Aiko picks effort on her phone and opens claude.ai/code to see the current model.